A client that paces its own `speed: "fast"` requests to the Claude API needs the per-minute ceiling, the tokens left and the reset time. For output tokens it reads `anthropic-fast-output-tokens-limit`, `anthropic-fast-output-tokens-remaining` and `anthropic-fast-output-tokens-reset`. The input side has `anthropic-fast-input-tokens-limit`, `anthropic-fast-input-tokens-remaining` and `anthropic-fast-input-tokens-reset`. A person can instead view the limits on the Claude Console's Rate limits page. Together the six are the fast mode rate limit headers.